Knitting patterns get resized by Claude Haiku 4.5 in a small craft app hosted on Claude Platform on AWS. For complicated sweaters, the maker would like Haiku 4.5 to ask Claude Mythos Preview for a plan before it recalculates the stitch counts.

The advisor tool (beta) is the feature for this: an executor model does the work and consults an advisor model mid-generation. This particular choice fails on two counts, however. Claude Mythos Preview is listed for the advisor on the Claude API, for both the Messages API and Claude Managed Agents, but not on Claude Platform on AWS. Moving to the Claude API wouldn't rescue the plan either, because Mythos Preview isn't among the advisors that a Claude Haiku 4.5 executor accepts.

Claude Opus 5.5 (`claude-opus-5-5`) clears both checks: AWS lists it, and Haiku 4.5 accepts it as an advisor.